Kenji, a platform engineer, listed one entry in his agent's approved tools and assumed everything else was switched off. Reviewing the setup, a colleague pointed out that the shell was still within the agent's reach. In the Python Claude Agent SDK, `ClaudeAgentOptions` has two separate lists, and the Claude Cookbook's observability agent notebook (September 12, 2025) spells out the difference. `allowed_tools` only controls permission prompting; it does not decide which tools are available. `disallowed_tools` is required to actually restrict tool usage.

For an agent built on the GitHub MCP (Model Context Protocol) server, Kenji therefore needs both arguments:

```python
ClaudeAgentOptions(
    model="claude-opus-5-5",
    allowed_tools=["mcp__github"],
    disallowed_tools=["Bash", "Agent", "WebSearch", "WebFetch"],
)
```

With only the first list, Bash would remain available. `Agent` is the subagent tool, which was named `Task` before claude-agent-sdk 0.2.